A student named Kwame has a Bash script showing his git branch at the bottom of Claude Code. He already writes the results to a temp file, but he needs one yes-or-no test that tells the script whether to ask git again.

The Bash caching example for the Claude Code status line, the bar his script fills, wraps that test in a function called `cache_is_stale()`:

```bash
CACHE_MAX_AGE=5  # seconds

cache_is_stale() {
    [ ! -f "$CACHE_FILE" ] || \
    [ $(($(date +%s) - $(stat -c %Y "$CACHE_FILE" 2>/dev/null || stat -f %m "$CACHE_FILE" 2>/dev/null || echo 0))) -gt $CACHE_MAX_AGE ]
}
```

The function is true when the file is missing, or when `$(date +%s)` minus the file's modification time is greater than `$CACHE_MAX_AGE`. The Linux form `stat -c %Y` must stay ahead of the macOS form `stat -f %m`. Kwame puts his git commands inside `if cache_is_stale; then ... fi`.